"Show me how a finance team or a legal team really uses this," a skeptical controller tells the colleague who proposed bringing in an AI tool. She distrusts hypothetical scenarios and wants to know whether the company that makes the tool relies on it for its own work.

Her colleague can point her to Anthropic's guide "Deploying Claude across your organization: How Anthropic uses Cowork", which explains how to deploy Claude Cowork across a business function. The examples in the guide come from four of Anthropic's own teams: finance, legal, sales, and product. Alongside them, the guide draws on customers running Claude Cowork in production. The controller can therefore look at examples from Anthropic's finance and legal teams, the two she asked about, and compare them with examples from outside companies.